**Q: If I block a connector tool on a custom role, can someone dodge it by switching to their phone or to Claude Code?**

No. On Claude Enterprise plans, custom-role connector permissions are enforced on Anthropic's servers, so they hold on every Claude surface that routes connector traffic through Anthropic. Claude on web and desktop hides blocked connectors, grays out blocked tools, and limits the approval menu. Claude Cowork, both cloud and desktop, behaves the same as web. Claude Mobile on iOS and Android rejects calls to blocked tools. In Claude Code, blocked tools are rejected and appear as disabled. The permissions apply to members whose role is "Custom" and to connectors the organization added; they don't cover connectors run locally on a member's machine or Cowork deployed on a third-party platform.